**When deciding what to ship becomes the bottleneck**

What does an AI-native operating model look like once a team's bottleneck has moved from writing code to deciding what to ship? That question was announced as the follow-on topic of a Code with Claude session. The plan, as set out on claude.com, was to take the lens used in an airline refund fee case study and apply it to teams. Myrealtrip and AICX were the presenters named for the session.